Multi-step reasoning, code generation, web search, and code execution are the four needs that Anthropic names as reasons for an app to hand a request off to Claude while keeping quick, local tasks on the device. This split is enabled by the beta Swift package, announced June 9, 2026, that adds Claude to Apple's Foundation Models framework as a server-side `LanguageModel`.